Keeping an IP portfolio register current can be done in two ways. The manual way is to edit `portfolio.yaml` by hand, which needs no IP management system. The automatic way is to connect Anaqua, after which the renewal-watcher pulls the register itself. Both options belong to ip-legal, the intellectual property plugin in Anthropic's claude-for-legal GitHub repository, which treats Anaqua as optional and keeps working when it is not connected.